**I have hundreds of tools and want Claude to look them up as needed. What does that conversation look like from start to finish?**

The Claude Cookbook recipe "Tool search with embeddings" (published November 24, 2025, Python) is built around one meta-tool, `tool_search`, which your own application implements. Its intended flow has five steps:

1. Claude begins with `tool_search` as its only available tool.
2. When Claude calls `tool_search`, your application runs a semantic search over embeddings of your tool library and returns the matching tools.
3. Claude can use the discovered tools immediately.
4. Each time Claude calls a discovered tool, your application executes it. The recipe uses mock responses for this step.
5. The loop repeats until Claude has a final answer.

The recipe's requests also send the beta header `anthropic-beta: advanced-tool-use-2025-11-20`.